A research director is deciding whether to let his team use Claude for pre-market write-ups, and he first wants to know in what order the work gets done. The morning-note skill, part of the earnings-reviewer plugin in Anthropic's anthropics/financial-services repository, lays out a workflow of four steps. Step 1, Overnight Developments, scans the coverage universe (the stocks the analyst follows) for relevant events. Step 2, Morning Note Format, puts the findings into a template meant to be read in 2 minutes. Step 3, Quick Takes on Earnings, adds a short reaction if a coverage company has reported. Step 4, Output, delivers Markdown text for email or Slack, or a Word document when formal distribution is needed, at 1 page maximum. The director can compare a draft with those four steps to see what each one contributed.